`worktree kept because session <id> also uses it` is the message Claude Code shows when you delete a background session whose git worktree, the separate checkout it edits in, is shared with another session. The session you deleted leaves the list. The worktree remains on disk, uncommitted changes included. To remove it, wait for the other session to finish, commit and push whatever you want to keep, and then delete that second session as well. The behavior is the same in agent view (`claude agents`, research preview) and with `claude rm`.